**Q: I thought it was either/or: built-in tools or my custom ones. Can a Claude Managed Agent have both?**

Yes. In Claude Managed Agents, the built-in agent toolset is one more entry in the agent's `tools` list, placed alongside any custom tools. Its type is `agent_toolset_20260401`. With the Anthropic Python SDK's beta surface:

```python
tools = [
    {
        "type": "agent_toolset_20260401",
        "default_config": {"enabled": True, "permission_policy": {"type": "always_allow"}},
    },
    {
        "type": "custom",
        "name": "find_notes",
        "description": "Return stored notes, optionally filtered by tag.",
        "input_schema": {
            "type": "object",
            "properties": {"tag": {"type": "string"}},
            "required": [],
        },
    },
]
```

The `default_config` shown sets `enabled` to `True` and uses a `permission_policy` of type `always_allow`. Pass the list as `tools=tools` to `client.beta.agents.create`, together with `name`, `model` and `system`.